**`columns` after a user resize (Claude Code mods)**

The `columns` field of `$.ui.open` is a request, from a Claude Code mod, for the width of a pane that sits beside the transcript. It stops deciding the width once the user has resized a pane in that position. The resize counts whether it happened in the current session or an earlier one, and panes then open there at the width the user set. That saved width is bound by the same limit as `columns`: at most 45% of the terminal's width.

```javascript
// The user's own width replaces this request after a resize
await $.ui.open({ id: 'hello-tabs', columns: 40 })
```